**Q: I opened the MCP spec and the message definitions are all TypeScript. I work in Python. Does this mean that TypeScript code gets run somewhere, or that I have to switch languages?**

Neither follows from it. The Model Context Protocol (MCP) specification writes its message types in TypeScript for convenience, because TypeScript is a clear way to describe data structures and types. Those definitions are not executed as TypeScript code. Read them as descriptions of what each message looks like. The messages that clients and servers actually exchange are JSON, and the SDKs, including the Python SDK and the TypeScript SDK, live in their own repositories apart from the specification.